The live-preview opt-in of Claude Managed Agents (beta), `event_deltas[]`, attaches to one stream connection and is not a property of the session. Live previews are the `event_start` and `event_delta` events that show assistant text while the model is still generating. A connection opened without the parameter gets buffered (finished) events and neither preview event. In the Python SDK, only the first of these two streams previews text:

```python
with_previews = client.beta.sessions.events.stream(
    session_id=session.id,
    event_deltas=["agent.message"],
)
without_previews = client.beta.sessions.events.stream(session_id=session.id)
```